A video-rendering company runs agent sessions in a self-hosted environment on its own machines. Ahead of a long overnight run, the developer wants a helper role that cannot alter any session. On Claude Platform on AWS, blocking all write routes under `/v1/sessions` takes a deny on four IAM actions:

```text
aws-external-anthropic:CreateSession
aws-external-anthropic:UpdateSession
aws-external-anthropic:ArchiveSession
aws-external-anthropic:DeleteSession
```

One gap remains after that. A principal holding `ProcessEnvironmentWork`, the action meant for self-hosted environment workers, is still able to stop a session that runs in a self-hosted environment. The developer therefore also checks whether the helper role has that action, which should be granted only to principals that run such workers.